**MailProbe for Claude: it's two pieces, a connection and a skill, right?**

Yes. The MailProbe plugin in the Claude marketplace includes two components with nearly identical names. The first is Mailprobe, with a capital M, a connection that the plugin's listing describes as "Connects to api.mailprobe.dev". The second is `mailprobe`, all lowercase, a skill that comes with a description of what it does and when to use it. That description opens with "Verify email addresses with the MailProbe tools." One component is therefore the link to api.mailprobe.dev, and the other is for carrying out email verification with MailProbe's tools.